Prompt cache reads, meaning tokens served from the prompt cache, are billed at $0.20 USD per million on Claude Fable 5.2. Claude Opus 5 charges $0.50 USD per million for the same kind of read, so this line item shrinks after a migration even though input and output rates go up. The caching minimum doesn't move: each of the two models uses a 512-token minimum for prompt caching.